Priya is a backend developer who has been asked to make Claude answer questions from her logistics company's manuals. Her own documents are not cleaned up yet, and she wants a complete worked example to learn from first, with real text behind it.

She can start with "Retrieval augmented generation," a Claude Cookbook guide that Anthropic published on July 2, 2024. Retrieval Augmented Generation (RAG) lets Claude draw on internal knowledge bases or support documents, and this guide demonstrates how to build and optimize a RAG system with Claude. Its example knowledge base is the Claude Documentation, so Priya can study the method before her manuals are ready. The Python notebook covers a basic system, an evaluation suite, and two advanced techniques: summary indexing and re-ranking with Claude. To run it, she needs API keys from Anthropic and Voyage AI.